One array does two jobs in a recipe and meal-planning app: it draws the chat on screen, and it is sent to the Claude API as `messages`. After `claude-haiku-5-5` refuses mid-plan and another model takes over, Monday's menu shows up both before and after the handover. The obvious fix is to delete the first copy from the array.

With Resumable Messages (beta, header `resumption-2026-10-08`), that fix is half right. The model that takes over a refused turn restarts any refused text that has no tool result after it, and writes it following the `fallback` block. The earlier copy should disappear from the display, but it must stay in `messages`, where every complete block goes back as received.

So the app needs two views: an untouched history for requests, and a filtered one for the screen that hides text restarted after a `fallback` block.